Every time Jin, who manages a small print shop, sits down with Claude, he types out the same background about his business from a note that he keeps on his desktop. He would prefer something made for small businesses that he could adjust to suit his own shop.

The Claude for Small Business plugin is what Jin should look at. A business installs the plugin and can then customize it, so that it ends up tailored to that particular business. The plugin includes workflows such as planning payroll, closing the month, and getting a Monday brief.

For the steps, Jin can follow the Claude Academy resource "How to install and use the Claude for Small Business plugin", part of the collection "Claude for small business". It covers installation, a look at what the plugin contains, customization, and a first task.